**Questions and answers: where a launch-your-agent build ends**

*What does the process cover?* The interview reference of Anthropic's launch-your-agent skill, `references/interview.md`, describes a Claude Managed Agents build in six steps: light open and interview, stage, launch v0, work while it runs, grade and iterate, and make it theirs. The ordering principle is "v0 first, upgrades after".

*What happens in "make it theirs"?* An agent meant to run on a schedule gets a deployment, the object holding its cron schedule and initial events. Only relative dates go into `initial_events`, and a manual `run` tests the setup. Eval results are recorded for each agent version. Next directions are finalized and include the instruction "re-run evals before promoting any new agent version to the deployment".

*Does the founder get a user interface?* The skill's product is the worker agent. The way people talk to it later is chosen separately in interview question Q8 and written into NEXT-DIRECTIONS as terminal-only, internal surface or productized.

*Is staying in the terminal an unfinished state?* No. For a solo founder, scripts, `ant` and the Console count as a legitimate and complete interface.

*Who builds a customer-facing version?* The founder does. Under the productized option, the founder's app owns the UX, which means creating sessions and vaults per user, streaming events, rendering outputs and surfacing tool confirmations. The skill does not write that app, although the build sheet hands over the API map for it.